# Prompt review: a headcount reconciliation request for Claude Cowork

An analyst submits this draft for a month-end task in Claude Cowork:

```text
Reconcile March headcount.
```

**Comment 1: state the join.** Three tables are involved: the HR system's roster, the headcount plan, and payroll in the general ledger (GL). Name all three and add "by cost center and employee ID" so that Claude knows exactly how they join.

**Comment 2: name the categories.** Business partners need four answers: people hired but not planned, open requisitions, ghost roster entries (on the roster with no payroll), and miscoded contractors. When the prompt lists them, the reconciliation comes back already tagged.

**Comment 3: shape the output for its readers.** Budget owners are accountable by cost center. A reconciliation rolled up that way is ready to forward.

The revised prompt covers all three comments (FTE means full-time equivalent):

```text
Reconcile March headcount across the Workday roster, the FY26 plan, and payroll in the GL. Match by cost center and employee ID, list every difference (unplanned hires, budgeted heads still open, roster entries with no payroll, contractors miscoded as FTE), and write the reconciliation by cost center to the close folder.
```

**Optional improvements.** Each difference between the records is called a break, and two additions sharpen the draft. "Show the loaded-cost impact of each break" converts a count of people into a figure that leadership reacts to. Appending "compare to last month's recon and highlight new breaks" narrows the follow-up work to what moved.